**What does `agent_model_required` mean? I set `model` to `None` in a Managed Agents session override, hoping the platform would choose one for me.**

That 400 error tells you the request tried to clear a field that can't be cleared. In Claude Managed Agents (beta), `null` (Python's `None`) inside an `agent_with_overrides` object means "run this session with the field cleared". Every session needs a model, so `model` never accepts that instruction, and the API responds with `agent_model_required`.

You have two valid options. Drop the `model` key, and the session inherits the model from the agent version it references. Or name the model you want, for example `"model": {"id": "claude-sonnet-5-6"}`, which replaces the agent's whole `model` object for that session.